# Token lifetime in Claude Desktop's device-code bootstrap mode

A bootstrap server returns per-user configuration to Claude Desktop. When it also acts as the authorization server, it issues tokens through the RFC 8628 device-code grant, and each token passes through issue, use, renewal and revocation.

Issue begins with waiting. The app polls `token_endpoint`, sending `grant_type=urn:ietf:params:oauth:grant-type:device_code` along with the `device_code`, and the server replies `{"error":"authorization_pending"}` for as long as the user has not approved. The app keeps the polling interval between 1 and 30 seconds, and the whole grant times out after 5 minutes. Approval yields an `access_token` and `expires_in`. Whatever lifetime the server states, the app bounds it to at least 5 minutes and at most 30 days.

In use, the token is the bearer on `GET <bootstrapUrl>`. The server reads the token claims, looks up the user and returns that user's configuration.

Renewal is optional and has a condition: `inferenceGatewayBaseUrl` must share the `bootstrapUrl` origin, so that the same sign-in serves inference. The server may then add a refresh token, and optionally its lifetime in seconds:

```json
{
  "access_token": "eyJhbGciOiJSUzI1NiIs...",
  "expires_in": 3600,
  "refresh_token": "EXAMPLE-REFRESH-TOKEN",
  "refresh_token_expires_in": 86400
}
```

As the access token approaches expiry while the app is in use, Claude Desktop sends an RFC 6749 `grant_type=refresh_token` POST to `token_endpoint` and the user is not interrupted. This does not extend to startup: if the access token has already expired, the configuration fetch at launch asks the user to sign in.

To revoke the refresh token, the server answers with status `400` and the body `{"error":"invalid_grant"}`, and the user must then sign in again.